An older file-editing agent may be running a previous version of the text editor tool on Claude Opus 4.1. Moving it to Claude Opus 5.6 means bringing that tool up to date, a task that no other starting model has. A second task is just as exclusive to Claude Opus 4.1 and concerns the logic that reads `stop_reason` on a Messages API response. That logic should gain handling for one more value, `model_context_window_exceeded`.